# False positives in code scanning: the Semgrep case

A false positive is a security alert raised against code that carries no real risk. "Security tools are notorious for generating high volumes of alerts," said Bence Nagy, Staff Engineer at the cybersecurity company Semgrep, in Anthropic's case study of the company. He called it a widespread problem across the industry.

Semgrep's first breakthrough with AI came from a narrow test. As Nagy described it, the company checked whether an AI model could tell passwords actually leaked in code from harmless placeholders such as this one:

```
password=REPLACE_PASSWORD_HERE
```

Traditional security tools flag both a real password and this placeholder as vulnerabilities. Semgrep found that AI could accurately determine which alerts were genuine risks and which were false alarms, and that result led it to explore how AI could change its entire security platform.

The case study describes Semgrep's existing technology as the foundation for this AI-powered application security (AppSec). Its code analysis engine is fast and deterministic, and its rule syntax is friendly to large language models (LLMs). Building on them keeps the benefits of precise pattern matching while adding AI's ability to understand code context.

Noise filtering applies the same idea as a product feature. It is one of several Semgrep features powered by a variety of LLMs, Claude among them, and it analyzes security alerts to separate true issues from false positives. The case study reports that it reduces alert volume by 20% out of the box and by up to 40% over time. Semgrep measures its accuracy against evaluation suites that contain thousands of pre-classified security findings.